**`handleItem` with explicit values (Anthropic TypeScript SDK)**

`handleItem`, the method of the beta self-hosted worker that serves one claimed managed-agents work item, accepts explicit values when you have the objects in hand. The fields are `workId`, `environmentId`, `sessionId`, `environmentKey` and `workSecret`. If you iterate the poller (`client.beta.environments.work.poller(...)`) yourself and pass its items along, use `autoStop: false`, because `handleItem` stops the item.

```ts
await client.beta.environments.work.worker({ workdir: '/workspace', tools }).handleItem({
  workId: work.id,
  environmentId: work.environment_id,
  sessionId: work.data.id,
  environmentKey: process.env.ANTHROPIC_ENVIRONMENT_KEY!,
  workSecret: work.secret ?? undefined,
});
```